Objects in a customer-held Amazon S3 bucket for Enterprise Frontier Safeguards (EFS) are encrypted by default with a KMS key created by the Terraform setup file, not one supplied separately. The rule that does this reads:

```hcl
rule {
  bucket_key_enabled = true
  apply_server_side_encryption_by_default {
    sse_algorithm     = "aws:kms"
    kms_master_key_id = aws_kms_key.retention.arn
  }
}
```

It belongs to `aws_s3_bucket_server_side_encryption_configuration.retention`. Sibling resources enable versioning, set ownership to `BucketOwnerEnforced`, and switch on `block_public_acls`, `block_public_policy`, `ignore_public_acls` and `restrict_public_buckets`. Terraform rejects plans that delete or replace any of them, because each is marked `prevent_destroy = true`, as long as its block stays in the file.